**Q: My prospect's inbox sent back an out-of-office notice. Does the outreach-composer skill in Anthropic's Small Business plugin keep the follow-ups going, and are there other rules that apply to every sequence?**

It stops. The skill halts a sequence on any reply, and an out-of-office counts until it expires. The reason it gives is that a follow-up landing after someone already answered is the clearest possible sign of automation. Its universal rules also include never sending two messages in the same 48 hours and matching the prospect's medium. If the prospect replied by text, for example, the follow-up is a text.